# How to Prepare a SQLite Database and Schema String for Claude (Python)

These steps follow the Claude Cookbook notebook "How to make SQL queries with Claude" (March 3, 2024), in which Claude is handed a database schema as context, writes SQL for a plain-language question, and has that SQL checked on a small SQLite database. They cover everything needed before the first request.

**Step 1: install the SDK and create the client.** Run `%pip install anthropic` in a notebook cell, then import the libraries and name the model.

```python
import sqlite3
from anthropic import Anthropic

client = Anthropic()
MODEL_NAME = "claude-opus-5-5"
```

**Step 2: build the test data.** Calling `sqlite3.connect("test_db.db")` opens that file, or creates it when it does not exist yet. The notebook inserts five rows, and two of them appear here.

```python
conn = sqlite3.connect("test_db.db")
cursor = conn.cursor()
cursor.execute("""
CREATE TABLE IF NOT EXISTS employees (
id INTEGER PRIMARY KEY,
name TEXT,
department TEXT,
salary INTEGER
)
""")
sample_data = [
    (1, "John Doe", "Sales", 50000),
    (2, "Jane Smith", "Engineering", 75000),
]
cursor.executemany("INSERT INTO employees VALUES (?, ?, ?, ?)", sample_data)
conn.commit()
```

**Step 3: describe the table as text.** `PRAGMA table_info(employees)` yields one row per column, with the column name at index 1 and its type at index 2. Put each pair on a separate line inside a `CREATE TABLE EMPLOYEES (...)` wrapper.

```python
schema = cursor.execute("PRAGMA table_info(employees)").fetchall()
schema_str = (
    "CREATE TABLE EMPLOYEES (\n" + "\n".join([f"{col[1]} {col[2]}" for col in schema]) + "\n)"
)
```

Printing `schema_str` lists `id INTEGER`, `name TEXT`, `department TEXT` and `salary INTEGER`. This string is the schema context that goes into the prompt for `claude-opus-5-5`.